**Q: I'm building a custom tool that creates tickets, served by the Managed Agents session tool runner in Go. Anything about timing or restarts I should design for?**

Design for two things. First, the session tool runner, which executes custom tool calls for Claude Managed Agents in the Python, TypeScript and Go SDKs, gives each call 325 seconds. In Go, `ToolTimeout` changes that limit.

Second, a tool that was running when the process died runs again. Your ticket tool could therefore execute twice for the same call, so make it safe to repeat, for example by checking whether the ticket already exists before creating it. The same care applies to every custom tool that you hand to the runner.